**Briefing: four values to get right when changing TRES settings**

The TRES Finance plugin for Claude Code includes tres-settings-management, a skill that reads and writes configuration through the TRES MCP GraphQL API. Four of its inputs come with specific meanings or format rules.

**`costBasisStrategy`.** This organization setting governs how gains and losses are computed. When a user wants LIFO, the skill has Claude first run `admin { organizationSettings { costBasisStrategy } }`, present the existing value next to the new one, and caution that the switch triggers a recalculation touching all historical gain/loss calculations. Only after approval does `setOrganizationSettings(costBasisStrategy: LIFO)` run.

**`enabled`.** Inside the `setPlatformCollectionStatus` mutation, this flag maps onto two states. Setting it to `true` gives FULL, in which the platform is collected in commits. Setting it to `false` gives SKIP_ALL, in which the platform is fully skipped.

**DateTime fields.** Values such as `minLastSyncedAt`, sent through `setPlatformSettings`, have to be ISO 8601 and include a timezone:

```graphql
minLastSyncedAt: "2025-01-01T00:00:00+00:00"
```

**`assetIdentifiers`.** Balance rollup, meaning activity tracking based on balance differences for particular assets, is switched on by passing this argument to `setPlatformSettings`:

```graphql
balanceRollupSettings: {
  assetIdentifiers: ["native"]
  interval: DAILY
}
```

The list accepts `"native"`, which stands for the chain's own native asset, or contract addresses when the assets to track are tokens.